# From search results to factor flags: stages of a `/ip-legal:clearance` run

After intake and a knockout check for problems intrinsic to the mark, the `/ip-legal:clearance` skill in Anthropic's claude-for-legal repository directs Claude through these stages of a first-pass trademark triage.

**Stage 1: log the similar marks.** Every mark found in a search or supplied by the user gets six entries: exact characters and stylization, source, classes with the goods-services description, owner, status, and first-use date if available. A source might be a TESS registration number, Madrid designation, state registry, case citation, domain or social handle.

**Stage 2: widen the sweep.** Claude proposes 3–5 adjacent word families, meaning substitutes that a competitor would consider if the direct mark were unavailable, and asks the user to confirm or extend them. The step is required before concluding, because exact and near-exact matching misses marks adopted because the proposed one was taken.

**Stage 3: cross languages where needed.** For non-English-speaking jurisdictions, Claude adds translation equivalents, transliteration into scripts such as Cyrillic, Chinese/Japanese/Korean, Arabic, Hangul and Thai, and non-Latin-script marks that sound like the proposed mark when romanized. The skill says an English-only phonetic sweep misses the most common source of cross-border conflicts, and Claude must say so if it cannot perform this analysis.

**Stage 4: choose the test.** For US matters the choice follows where the user plans to enforce, the TTAB when registration is the immediate forum, or else the primary commercial forum. Examples include *Lapp* (Third Circuit), *Frisch's Restaurants* (Sixth) and *Scotch Whisky Association* (Seventh). The output records the pick.

**Stage 5: flag each factor.** Without giving a verdict, Claude notes what cuts each way and what is uncertain on similarity of marks, similarity of goods or services, trade channels, consumer sophistication, prior-mark strength, intent, actual confusion and likelihood of expansion.